Extended thinking ignores difficulty when deciding whether to think: a supporting model such as Claude Opus 4.5 reasons at the start of each assistant turn, hard request or not. How much it reasons can vary. The `budget_tokens` value in this deprecated Messages API mode works as a target, so Claude may finish far below it, and it should not be read as a cap. The one hard limit on the request is `max_tokens`.